`MobileRTCSample` and a set of Objective-C sample presenters are included in the Zoom iOS SDK package `zoom-sdk-ios-6.7.5.33005`. Anyone wanting to know which SDK build the Zoom plugin's iOS guidance was checked against can use that package name: it is the local package listed as checked in the Meeting SDK iOS Guide, which the partner-built Zoom plugin keeps in the GitHub repository anthropics/knowledge-work-plugins.